**Q: I'm about to try the design-critique skill from Anthropic's Design plugin. My understanding is that I should bring the design and some background, and that naming a focus area is up to me. Do I have that right?**

Yes. The skill asks for three inputs, and only the focus is marked optional. The first is the design itself, as a Figma URL, a screenshot or a detailed description. The second is context: what the design is, who it is for, and whether its stage is exploration, refinement or final. The third is the optional focus, which directs the review toward one part of the work. The skill's own examples are "Focus on mobile" and "Focus on the onboarding flow".